Optimization Function Selection, a skill in the bio-research plugin of Anthropic's knowledge-work-plugins repository, ends its key principles with two on alignment. "Align Communication" says a scientist's words should signal their evaluation framework; in a paper abstract, for instance, "reveals" suggests basic science and "enables" suggests technology. "Match Project to Values" says the project should fit the scientist's own values, because "Life is too short for misaligned work."